Pasting an entire aquarium care guide into the prompt string is how a pet shop's advice widget currently works. The developer would prefer to send the guide as its own file and point to it. The Files API does this in two steps. First, upload the file and keep the returned object. Second, put its `id` in a message. With the Anthropic PHP SDK (0.43.0 or later, no beta header):

```php
use Anthropic\Core\FileParam;

$file = $client->files->upload(
    file: FileParam::fromResource(fopen('aquarium.txt', 'r'), contentType: 'text/plain'),
);

$message = $client->messages->create(
    model: 'claude-opus-5-6',
    maxTokens: 1024,
    messages: [['role' => 'user', 'content' => [
        ['type' => 'document', 'source' => ['type' => 'file', 'fileID' => $file->id]],
        ['type' => 'text', 'text' => 'How often should the filter be cleaned?'],
    ]]],
);
```

The value `$file->id` links the two calls. If the upload was given an expiry, a message that references it after that time fails.